**`CLAUDE.md` and rules are guidance; `settings.json` is enforced**

`CLAUDE.md` and the files in `.claude/rules/` are guidance that Claude reads, and Claude Code doesn't enforce them. Enforcement comes from `settings.json`, whose contents Claude Code applies directly. Two mechanisms there matter: permissions control which commands and tools Claude can use, and hooks run your scripts at specific points in a session. Both take effect whether Claude follows them or not.